Anthropic and Andela's "Scheduled tasks" webinar, scheduled for Dec 22, 2026, has a topic titled "How to write a task that runs well without you". It teaches five habits for writing a scheduled task, which is recurring work that Claude runs on a schedule. Anthropic's outline names three of the five: asking for drafts, reporting on quiet days and keeping track of what's done.